**When a client cannot stay connected for a whole agent turn**

Some clients restart, pause, or run on an unreliable network while a Claude Managed Agents session is still working on its turn. If such a client loses its connection partway through, it has no clean means of picking up at the spot where events stopped arriving, and it cannot suspend and continue later. These constraints belong to streaming session events over SSE (server-sent events), which requires the client process to remain running from the start of the turn to its end. Polling with `events.list` survives process restarts.